A prompt writer has just watched a colleague turn one specialist agent into a tool call, and she needs to know what the dispatching agent's instructions should now say so that it stops handing work over the old way.

The v1 change in the support-desk example of anthropics/single-agent-loop-kit made two edits to `app/prompts/router.md`, the prompt for the router that directs each request. Diagnostics was taken off the list of specialists. One paragraph was added, telling the router to call the `diagnose_device` tool and to ask for a serial number when it is missing. That instruction matches the code in `app/orchestrator.py`, where `serial` is a required parameter and a call without it is refused.